**Where roles are attached to an RBAC Group**

Attaching an RBAC Role to an RBAC Group in a Claude Enterprise organization happens in the admin settings, not through the RBAC Groups API. The Claude API only reports the result. A client that creates a group with `POST /v1/organizations/rbac_groups` cannot assign roles in that request, but it can see the attached RBAC Role IDs in the `role_ids` field of the `RBACGroup` object. This API is offered only to Claude Enterprise organizations.